"GP-provided valuation packages are untrusted" is the premise behind a three-tier security design in Anthropic's anthropics/financial-services repository. One tier, `package-reader`, is exposed to the untrusted documents from general partners (GPs). The other two, `valuation-runner` / Orchestrator and the Write-holder `publisher`, are kept away from them. This three-tier isolation belongs to the Valuation Reviewer managed-agent template in `managed-agent-cookbooks/valuation-reviewer`.